The address pubmed.mcp.claude.com is where the connector named PubMed connects. This connector comes as part of a Claude marketplace plugin, and it is the only connector which that plugin contains. The plugin is also called PubMed, and the marketplace presents it as an MCP server for searching research articles and biomedical literature.